**Comparing the four metric categories in the people-report skill**

The people-report skill, found in the human-resources plugin of Anthropic's knowledge-work-plugins repository, sorts its key metrics into four categories: retention, diversity, engagement, and productivity.

| Category | Metrics listed |
|---|---|
| Retention | Overall attrition rate (voluntary + involuntary); regrettable attrition rate; average tenure; flight risk indicators |
| Diversity | Representation by level, team, and function; pipeline diversity (hiring funnel by demographic); promotion rates by group; pay equity analysis |
| Engagement | Survey scores and trends; eNPS (Employee Net Promoter Score); participation rates; open-ended feedback themes |
| Productivity | Revenue per employee; span of control efficiency; time to productivity for new hires |

Retention concerns who stays and who leaves. It carries two attrition figures: an overall rate, which combines voluntary and involuntary exits, and a separate regrettable attrition rate. Average tenure and flight risk indicators complete the group.

Diversity spans several points in employment. Pipeline diversity examines the hiring funnel by demographic, representation describes the workforce by level, team, and function, and promotion rates by group and pay equity analysis address advancement and pay.

Engagement mixes numbers with text. Survey scores and their trends, eNPS, and participation rates are numeric, while themes from open-ended feedback come from what employees write.

Productivity is the shortest list, with three metrics where the others have four. It pairs a financial ratio, revenue per employee, with span of control efficiency and the time that new hires take to become productive.